Custom tools handled by a developer's own application can sit alongside the built-in toolset in an agent made with Claude Managed Agents. Anthropic shows this combination in an incident response agent for site reliability engineering (SRE). The on-demand webinar that walks through the mix is called "Cooking with Claude: Building an SRE Incident Response Agent."